**Q: I've never made a Telegram bot. How do I get one for the Claude Code Telegram plugin, and what will I be asked for?**

Open a chat with @BotFather on Telegram and send `/newbot`. BotFather asks for two things. The first is a name, the display name shown in chat headers, which can be anything and may contain spaces. The second is a username, a unique handle that ends in `bot`. The username becomes the bot's link, so `my_assistant_bot` is reached at `t.me/my_assistant_bot`.

BotFather then replies with a token that looks like `123456789:AAHfiqksKZ8...`. Copy all of it, including the leading number and the colon, since those are part of the token. You later give this token to the plugin's MCP server, the process that logs into Telegram as your bot.